Diego, an engineering manager, uses Claude Code with GitHub and Jira servers connected. He has found their ready-made review and issue-creation commands, but he can't tell how to say which pull request to review or what the new issue should be called.

These commands are MCP prompts: prompts that a Model Context Protocol (MCP) server exposes and Claude Code offers as commands. Arguments go after the command, separated by spaces. To pass the single argument `456` to the `pr_review` prompt on the `github` server, he types:

```text
/mcp__github__pr_review 456
```

Two arguments, `login-bug` and `high`, go to the `create_issue` prompt on the `jira` server like this:

```text
/mcp__jira__create_issue login-bug high
```

Both use the `/mcp__servername__promptname` form. A prompt that takes no arguments is typed with nothing after it.